Tracing where protected health information (PHI) travels shows two boundaries of Anthropic's HIPAA readiness. If an external tool or service connected to your Claude application processes the data, that is a third-party integration, and it isn't covered. If Claude runs on a platform that a partner operates, coverage doesn't apply either, and you refer to that platform's compliance documentation. The partner-operated platforms are Amazon Bedrock and Claude Models on Google Cloud (Google managed).